Retrieving a task by its ID, creating one, updating one and searching across tasks each correspond to a separate tool name: `getTaskById`, `createTask`, `updateTask` and `searchTasks`. Adding a comment is handled by `addComment`. All five tools for this ClickUp task work are supplied by the ClickUp plugin that appears in the Claude marketplace on claude.com.